**Q: I set Name ID format to EmailAddress in our Okta app for Claude, so I figure the email is covered and I can skip Attribute Statements. Anything else before SAML is finished?**

Don't skip them. The Okta SAML app for Claude also needs an entry under **Attribute Statements** with the name `email` and the value `user.email`, in addition to the Name ID format setting. After that, download the **Identity Provider metadata** XML from Okta and upload it in the WorkOS setup flow when it prompts you. That flow runs in Claude's Identity and access settings, at claude.ai/admin-settings/identity for Team and Enterprise plans or platform.claude.com/settings/identity for Console organizations. If you use group mappings, a Group Attribute Statement named "groups" is needed as well.